Rafael leads a small public relations group with firm habits: short headlines, plain wording, and a particular order for client updates. He has only ever trusted AI tools with small lookups, because anything larger came back needing a rewrite to sound like his team.

Claude Tag suits a gradual approach. It adds Claude to a channel in a team workspace like Slack and is available for Team and Enterprise accounts. Claude follows along in the channel and learns the team's styles and preferences, so the team can give it harder tasks over time. Rafael can add Claude to the group's channel, begin with quick questions and simple summaries, and state preferences as they come up. Later he can move on to more demanding requests, such as drafting an entire client document.